**Comparison: Image Pruning and Server-Side Summarization**

The computer-use-best-practices quickstart in Anthropic's claude-quickstarts repository has two ways to bound the size of a computer-use conversation. Interval pruning replaces old screenshots with placeholders in periodic drops called rollovers. Summarization is switched on by `cfg.enable_autocompaction`, which enables the API's server-side context-management edit. When total input tokens cross `cfg.autocompaction_trigger_tokens`, the server runs a separate sub-call that condenses the conversation into a short summary block, and on the next turn the client drops everything before that block. Autocompaction is a first-party-only beta feature, applied only on supported models (Sonnet/Opus).

The project's README compares the two as follows.

| Question | Interval-prune rollover | Summarization |
|---|---|---|
| What is processed? | Only the suffix that changed is re-processed. | The entire conversation goes in, as a full extra API turn. |
| What is generated? | It produces no output tokens. | A multi-paragraph summary comes out. |
| What happens next? | Caching resumes on the new, stable prefix. | The next turn starts with a cold cache. |
| What survives? | Old screenshots are deleted outright. | A textual account of what happened remains. |

Summarization is the more expensive event, but it preserves more information. Because pruning leaves no account of the deleted images, the README advises keeping `cfg.image_prune_min` high enough that the model still has the visual context it needs after a rollover.

Pruning is much faster and cheaper in the short run. It may cost more across many future turns, since it never deletes user or assistant messages and these can accumulate.

On long, screenshot-heavy tasks, where images alone would cross the trigger, the README favors pruning: one inexpensive rollover every `cfg.image_prune_interval` images is much cheaper than summarizing. Even when dollar costs are close, the rollover is dramatically faster, because the summary's output tokens are slow to generate.